**What "global git config" covers under `--use-anthropic-git-proxy`**

`--use-anthropic-git-proxy` makes a Claude Code self-hosted runner delete and replace, without a backup, the global git config of the user it runs as. That config means all three of these:

- `~/.gitconfig`
- the file that `GIT_CONFIG_GLOBAL` names, if you set that variable
- the whole `$XDG_CONFIG_HOME/git` directory, by default `~/.config/git`

Store git settings that aren't secret, such as identity and `safe.directory`, in the system git configuration instead. The flag applies to self-hosted environments, which are in public beta on Team and Enterprise plans.